**Q: Claude's analysis of our quarterly numbers feels superficial, although thinking is in use. My instinct is to paste "think step by step" at the top. Good first move?**

No, leave that line out to begin with. Thinking, the reasoning Claude does before it answers, already covers what the instruction asks for. For shallow answers on the Claude API, work through the fixes in this order:

1. Raise effort, the setting for how many tokens Claude spends on the whole response, including how often and how deeply it thinks.
2. Then steer Claude's thinking from the prompt.

Effort comes first and prompt steering comes second, so try a higher effort level on the same prompt before you rewrite anything.